Matching a project's records from before and after an upgrade cannot be done with a field from the Claude Enterprise Analytics API, because none connects them. The original classic project becomes archived and keeps its chats, while a separate project is created in the new projects experience. Both project endpoints, classic and new, can therefore list it, each with a different identifier; the newly created project's identifier begins with `chan_`.